**A thread ending is not always a failure**

Threads in a Claude Managed Agents (beta) multiagent session can end for ordinary reasons as well as bad ones. A thread may have been archived. It may have existed for a consultation with an advisor, the model that the primary thread asks for guidance mid-turn, and that consultation may have finished. Or it may have hit an error from which it cannot recover. All of these are reported by one event type, `session.thread_status_terminated`, so its arrival alone does not imply an error.